**The auto mode recommendation in `/insights`**

`/insights` in Claude Code received an auto mode recommendation in version 2.1.281 (September 23, 2026). Auto mode is the mode in which a classifier reviews Claude's actions. The recommendation looks at your recent sessions and gives an estimate of how many permission prompts auto mode could have handled in them.